A legal assistant opening a file for a returning client wants to reuse the short name from last year's finished deal. In the commercial-legal plugin from Anthropic's claude-for-legal repository, that short name is a slug, written in lowercase with hyphens, as in `acme-msa-2026`, `zenith-renewal` or `vendor-xyz-nda`. When someone runs `/commercial-legal:matter-workspace new <slug>`, the `matter-workspace` skill tells Claude to confirm first that the slug is not already present in `matters/<slug>/`, where open matters live, or in `matters/_archived/<slug>/`, where closed ones are kept. If it is reused in either place, Claude is to ask the user to pick a different slug. Since last year's deal sits in the archive, the assistant will be asked for a fresh name.